**Q: We're at the whiteboard stage of a product built on Anthropic's models. Is there a set of design principles for preventing child abuse that we could start from?**

Look at Safety by Design for Generative AI, published by Thorn and All Tech Is Human. It is a set of principles and practical mitigations for preventing child sexual abuse, and it spans the develop, deploy and maintain phases of an AI product. Anthropic is a signatory to these principles and encourages developers building on its models to consider them when designing their own safeguards. This is encouragement: Anthropic does not require any specific vendor or program.